Docfarm is a plugin listed in the Claude marketplace at claude.com/marketplace/plugins/docfarm. Its listing sums up the product in one line: "Host, share, track and collaborate on anything you build with AI." The plugin's slogan, "Create with Claude, share with Docfarm," describes a division of labor in which content is made with Claude and then hosted and distributed through Docfarm.